# The common shapes of a Claude skill

A custom skill for Claude needs only one file, `SKILL.md`, which holds a name, a description and instructions. Reference files and scripts are optional additions. Anthropic's skills repository, at github.com/anthropics/skills, contains working skills that anyone can read and copy, and three of them show how a skill grows from instructions alone to instructions with code.

**Instructions only.** `brand-guidelines` consists of a single `SKILL.md`, without scripts or reference files. It is a good model for a skill such as a style or formatting rule.

**Instructions with sample documents.** `internal-comms` pairs its instructions with an `examples/` folder. The folder holds sample documents, and `SKILL.md` tells Claude to consult them.

**Instructions with references and scripts.** `pdf` has instructions, two reference files that cover less common tasks, and a `scripts/` folder. Claude runs those scripts to fill forms and extract tables.

The order of these three follows the recommended way to write a skill. An author begins with Markdown instructions and adds a script only when a step needs code. Example inputs and outputs belong in the skill as well, because they give Claude something to match when it produces the result you expect.

When you borrow from the repository, take the structure rather than the contents. The folder layout and the frontmatter (the block that names and describes the skill) stay, and your own instructions replace the original ones.